# Bug report: importer rejects senders from AWS and Google Cloud

**Component.** A Python importer that stores flagged-message reads from the beta Safety Cases API. Each read names the sender that Anthropic recorded in a field called `actor`.

**Symptom.** Reads from Claude Platform import correctly. Reads from Claude Platform on AWS and from Claude Models on Google Cloud (Anthropic managed) raise an error.

**Faulty code.** Here `record` is the parsed JSON of one read:

```python
KNOWN = {"user_actor", "api_actor", "service_account_actor"}

if record["actor"]["type"] not in KNOWN:
    raise ValueError("unknown sender")
```

**Analysis.** The code has three defects.

1. The set holds only the Claude Platform types. Both cloud platforms report a `federated_actor`.
2. A message has at most one recorded sender, and `actor` is `null` when there is none, so the lookup crashes on such reads.
3. Adding `federated_actor` to the set would not be enough. Anthropic can introduce further types for `actor`, `read_reason`, and `content_unavailable_reason`, and the importer should accept values it does not know.

**Fix.**

```python
actor = record["actor"]
sender_type = actor["type"] if actor is not None else None
```

The importer now keeps the whole `actor` object and raises nothing for an unfamiliar type.

**Follow-up for display.** On AWS, show `provider.signed_principal`, the IAM principal's ARN, which AWS signs. Show `subject`, the caller's identifier, with a caution: when it is a role session's ARN, the caller might have picked the session name. On Google Cloud, show `subject` for the caller and `provider.project_number` for the project's number.